Moving a custom desktop extension (an MCP Bundle, or MCPB) to a newer release in Claude Desktop requires no removal or reinstall. In `manifest.json`, `version` goes up from the version currently uploaded while `name` keeps its existing value. A different `name` would produce a separate custom extension, not an update. With the file ready, the Team or Enterprise plan Owner goes to the custom upload pane and submits it through the kebab menu command "Upload new version".